Attaching your own Amazon S3 bucket through the Claude Admin API does not switch off Anthropic Human Review by itself, yet Enterprise Frontier Safeguards (beta) requires it off. Add this Python dictionary entry inside `inference_data_privacy`, next to `safeguards_storage`, in the one attach request:

```python
"human_review": {"type": "disabled"},
```

After the request succeeds, allow up to 2 hours, because Anthropic's reviewers might still see the workspace's data until the setting applies. An attach sent with review still on and without this entry is refused with `human_review_on_with_external_storage`.